**The three lookups in the Anthropic managed IAM reference**

The IAM reference for Claude Models on Google Cloud (Anthropic managed) is a lookup resource with three subjects: permissions, roles, and audit log types. IAM is the mechanism through which a Google Cloud project grants access. The reference concerns the offering in which Anthropic operates the Claude API, where the roles that grant access are `roles/claude.admin`, `roles/claude.user`, and `roles/claude.viewer`. Access to the other offering, Claude Models on Google Cloud (Google managed), is granted separately, through Agent Platform IAM roles.